**Do unused tool definitions take up space in requests to Claude?**

*My agent has 60 tools, including GitHub and Slack ones. I assumed a tool only adds tokens when Claude actually calls it. True?*

That assumption is wrong. Without tool search, all 60 tool definitions travel in every request, even when most requests need just 2 or 3 of the tools. A definition is the text telling Claude what a tool does, and it is sent whether or not the tool gets called.

Tool search changes this. Suppose the agent is investigating failed payments in an online store. Claude looks up the GitHub tools only at the point where it needs to open an issue about the bug, and only the definitions of those tools are added to what Claude reads.